A university research office has signed a contract for AI tools and wants a way to tell whether the rollout is working. Daniel MacArthur, a professor at the Garvan Institute, proposed a measure when Anthropic asked what he would tell research organizations thinking about adopting AI. Expressing excitement and support is easy, he said. The big test is how fast an organization can go from having a postdoc who is excited about agentic coding tools to the point where that postdoc is using them to write real software. "It's not just about setting up an enterprise agreement," he said. Organizations have to work out how to support their teams, build the right guardrails, and clear everything out of their way so they can start executing as quickly as possible.